# Answering heartbeats on both Zoom RTMS sockets

Heartbeat handling is needed twice in a Zoom RTMS client, since the signaling (control) connection and the media (data) connection each receive pings. Whichever socket delivers a message with `msg_type` 12 gets back a message with `msg_type` 13 that echoes the same `timestamp`. These are named KEEP_ALIVE_REQ and KEEP_ALIVE_RESP. The signaling version in the Zoom plugin's SDK-free RTMS example (anthropics/knowledge-work-plugins) reads:

```javascript
signalingWs.send(JSON.stringify({
  msg_type: 13,               // KEEP_ALIVE_RESP
  timestamp: msg.timestamp
}));
```